Claude 101, the Claude Academy course from Anthropic's education team, treats collaborating with the AI assistant Claude as a skill that can be learned, by people new to AI and by existing users alike. The course also advises that filling Claude's empty box is easier when a person already knows what they want to do.